A small team running a bike-rental app has a CI step written purely in shell. It needs to make one administrative call to their Claude organization, and nobody wants to add an SDK program or store a key for it.

The `ant` CLI supports Workload Identity Federation directly, where a job authenticates with its identity token under a federation rule. There are two quick ways to configure it. The CLI reads the same variables as the Claude SDK: `ANTHROPIC_FEDERATION_RULE_ID`, `ANTHROPIC_ORGANIZATION_ID`, `ANTHROPIC_SERVICE_ACCOUNT_ID` and `ANTHROPIC_IDENTITY_TOKEN_FILE` (or `ANTHROPIC_IDENTITY_TOKEN`). Alternatively it takes four flags: `--federation-rule`, `--organization-id`, `--service-account-id` and `--identity-token-file`.

Either way the CLI performs the token exchange itself, and `ANTHROPIC_API_KEY` and `ANTHROPIC_AUTH_TOKEN` should be unset because they outrank federation. Flags or variables suit this single command. A job with several `ant` commands should use a federation profile, which caches the access token.